An organization can keep the `allowed-tools` frontmatter of skills synced from claude.ai from taking effect in Claude Code. Ordinarily, Claude Code honors that field when a synced skill is used on the user's own machine, whether the session runs in the terminal, in VS Code, or through the Agent SDK. The organization setting that switches this off is `allowManagedPermissionRulesOnly`; while it is turned on, the field has no effect for these skills.